An older version of a podcast show-notes tool told Claude to halt whenever it wrote a marker such as `END`. The developer has since moved to schema-shaped JSON but kept the marker, and one episode summary now ends mid-sentence, right where that word appeared.

The marker is a stop sequence: text that ends generation. With structured outputs on the Claude API, a stop sequence ends the JSON early only at a place where the schema allows that text, such as inside a string. A free-text summary is such a place. Anywhere else, the text counts as output that doesn't match the schema.

The developer should check whether the marker could appear inside any string field. The tool should also parse the JSON only when `stop_reason` is `end_turn`, since other stop reasons can leave output that doesn't match.